The commercial-legal cold-start interview, from Anthropic's claude-for-legal repository, offers a range of positions on each AI/ML training rights dimension, and three of the stricter ones are these. On implicit grants via privacy-policy incorporation, a team can refuse if the policy can change unilaterally. On anonymization, it can require a named standard (GDPR Recital 26, HIPAA Safe Harbor) rather than accept "anonymized" without a definition. On competitive contamination, it can require a competitive-isolation commitment when the vendor serves competitors.